**`between_tools` and omitted `thinking` under refusal fallback**

`thinking: {"type": "between_tools"}` is the single setting that the Claude SDKs' beta refusal fallback middleware converts for a fallback model. The retry sends it as `disabled`, unless the fallback entry's own `thinking` applies. A request with no `thinking` field is treated differently: it takes the fallback model's default, which on Claude Opus 4.8 is no thinking. To keep thinking on the retry, put this on the request:

```json
{"thinking": {"type": "adaptive"}}
```